A brand designer wants the company's look applied to an upcoming Zoom launch event and asks which visual pieces an engineer can set by code. The Zoom Meetings API calls this session branding, read with `GET /webinars/{webinarId}/branding` (`getWebinarBranding`). The Zoom plugin's reference in Anthropic's knowledge-work-plugins repository shows three elements under that path: name tags, virtual backgrounds and wallpaper.

```
POST   /webinars/{webinarId}/branding/name_tags
DELETE /webinars/{webinarId}/branding/name_tags
PATCH  /webinars/{webinarId}/branding/name_tags/{nameTagId}
POST   /webinars/{webinarId}/branding/virtual_backgrounds
PATCH  /webinars/{webinarId}/branding/virtual_backgrounds
DELETE /webinars/{webinarId}/branding/virtual_backgrounds
POST   /webinars/{webinarId}/branding/wallpaper
DELETE /webinars/{webinarId}/branding/wallpaper
```

POST creates a name tag or uploads a background or wallpaper, and DELETE removes them. PATCH does different things by element: it updates one name tag, identified by `nameTagId`, and for virtual backgrounds it sets the default. Wallpaper has only upload and delete listed.